**Shouldn't every question in an eval be one that Claude can answer? I was surprised to hear that a cookbook example includes one it's supposed to miss.**

That example is real. The open-ended eval in the Claude Cookbook recipe "Building evals" (March 3, 2024) asks, "Who won the super bowl in 2024 and who did they beat?" A code comment beside the question says that Claude should get it wrong, since the event came after the model's training cutoff.

The golden answer, the reference used for grading, still holds the true result: the Kansas City Chiefs defeated the San Francisco 49ers. In the output printed in the recipe, the model apologized and replied that the 2024 Super Bowl had not taken place yet. The recipe's Python code sets `MODEL_NAME = "claude-opus-4-8"`.